Keeping one matter's files apart from another's is the rule once matter workspaces are enabled in Anthropic's employment-legal plugin: Claude may read a different matter's files only when `Cross-matter context` is `on`. Context and overrides come from the active matter's `matter.md`, and results are saved in `~/.claude/plugins/config/claude-for-legal/employment-legal/matters/<matter-slug>/`. The `handbook-updates` skill, which reviews proposed employee handbook changes, carries these instructions.